A product marketer at a software start-up has a launch next month, a finished brief and no clear idea what to ask Claude for once it is linked to her animation tool.

The listing for the Jitter connector, which brings Claude into files on the Jitter motion design platform, suggests five kinds of use:

- From brief to content: “Using the product launch brief we just worked on, create 3 animated social posts in Jitter.”
- On-brand creation: “Use our brand guidelines to create an animated announcement for our new feature.”
- Content at scale: “Create 5 variations of this campaign with different headlines and calls to action.”
- Repurposing content: “Adapt my product launch animation into square, vertical, and widescreen formats.”
- Iterating on existing work: “Find my Launch Campaign file, make the animations more dynamic”

With a brief in hand, she starts with the first.